**Allow for your organization: the switch that unlocks Inference hooks**

**Allow for your organization** is the claude.ai switch that makes Inference hooks usable in a Claude Enterprise organization. It sits in the **Inference hooks** section of the **Data and privacy** page under **Organization settings**. Turning it on unlocks the Inference hooks settings page and always forces **Enforce verdicts** off. The switch therefore never starts inspection by the AI security server on its own. Even a configuration that enforced verdicts earlier stays uninspected until **Enforce verdicts** is turned back on.